A median 6% of each reference sequence is unresolved in its experimental structure, because disordered loops and termini are missing, and this makes the references look slightly more hydrophobic than complete models. Designed binders, by contrast, are profiled from a predicted complex. The mismatch is why Binder Gauntlet's back-tests ask that experimental and predicted values be labelled whenever they share a table. In that 24-protein developability panel, structures exist for 18 references, partner chains for 15, and antibody Fab chains were trimmed to their Fv variable regions.